**Since approval requests on Bedrock apparently never expire, is it fine to queue them up and review a batch whenever we get around to it?**

The first half is right, but delay carries a risk. In Claude Managed Agents on Amazon Bedrock (beta), a session with a tool call waiting for approval has no time limit. It stays paused until your client responds to the confirmation request or interrupts the session.

The sandbox may not last as long. On Amazon Bedrock AgentCore Runtime, which gives each session its own container in your AWS account, a long wait can outlast that container and the files in it. An agent that built up working files before pausing could lose them. When you work through the queue, send each confirmation in a separate request.